Commercial counsel, product counsel, privacy/compliance teams and litigation support teams make up the stated audience of one plugin in the Claude marketplace. These four groups are the ones named in the listing, which describes a tool for in-house legal teams. The plugin built for them is Legal, whose outputs should all be reviewed by licensed attorneys.